**Odd one from our logs: `agent.deleted` showed up first, then `agent.archived` for the same agent, and our dashboard flipped it back to "archived". Is that a bug on Anthropic's side?**

That is permitted behavior. Managed Agents webhooks come with no ordering guarantee, so a `.deleted` event can land before the `.archived` event for the same resource. Sessions are affected too: `session.status_idled` may show up ahead of `session.outcome_evaluation_ended`. The fix is to stop letting the most recent arrival overwrite your dashboard. Treat each webhook as a prompt to fetch the resource, and record the state you get back. Deletion needs special handling: after `agent.deleted` no object is left to fetch, so treat that event as final and don't let a late `agent.archived` undo it.